**Q: We set `autoModeEnabled` to `true` a while ago. Now new scheduled tasks are starting in Auto mode on their own. Will it override people who chose a different mode?**

It won't. Projects and tasks keep a mode that a person picked.

What you're seeing came with Claude Desktop v19.56994.1, released December 22, 2026, which changed where Auto mode starts in third-party (3P) deployments if `autoModeEnabled` is `true`. New scheduled tasks, and projects with a main chat, start in Auto mode. In those tasks and projects, Auto mode's safety check decides on most actions in place of a person.